**What a ten-minute deploy can cost a webhook receiver**

If your receiver is unreachable for ten minutes during a deploy, events sent in that window may be lost for good. Anthropic's retries for organization webhooks (Claude API, beta) amount to a few attempts across a few minutes, after which it drops the event. Slowness has the same effect as downtime, because only a `2xx` returned within 5 seconds counts as a successful delivery. Move lengthy processing to after the response.